**`ANTHROPIC_MODEL` and `ANTHROPIC_DEFAULT_MODEL` in Claude Code**

`ANTHROPIC_MODEL` and `ANTHROPIC_DEFAULT_MODEL` both relate to Claude Code's `model` settings key, but they rank differently. `ANTHROPIC_MODEL`, exported in your shell, applies over the `model` key from any file. `ANTHROPIC_DEFAULT_MODEL` applies only when no file sets `model`. The difference exists because environment variables aren't a level in the settings precedence stack. Whenever a behavior has both a shell variable and a settings key, the one that applies is decided per pair.